**Q: One of the community skills I installed through the legal-builder-hub plugin is getting in my way this week, but I don't want to uninstall it. Is there a way to pause it?**

Yes. The legal-builder-hub plugin in Anthropic's claude-for-legal GitHub repository has a `disable` skill for this, which takes the name of the skill to pause:

```
/disable [skill name]
```

It disables a community skill that was installed through the hub without removing that skill's files. The command is meant for three situations: quieting a community skill temporarily, stopping a skill's hooks (its automatic triggers) from firing while keeping its config, and re-enabling a skill that was disabled earlier. Your case is the first of these.